**When two root cause candidates tie**

Equal support for two explanations of a defect is a finding in its own right, since stating the tie names the test that would resolve it. Both candidates are therefore shown. The list they belong to is ordered by the strength of the evidence, and every entry has one line for the test that would confirm it and another for the test that would kill it, with no combined wording allowed. These are the rules of Step 4 in root-cause-capa, a skill in Anthropic's Claude for Manufacturing plugin.